Claude Cowork gives legal teams access to Anthropic's legal connectors and plugins for work that spans many documents, such as triaging a batch of contracts, clearing a product feature for launch, or drafting a note on regulatory developments for the board. Scheduled tasks can automate recurring work like weekly regulatory update sweeps or intake triage. Projects, for their part, give matter teams a persistent workspace where precedents and prior drafts are retained across every conversation.